The CRM category in Anthropic's sales plugin, from the knowledge-work-plugins repository, has the placeholder `~~CRM`, the shared name for that category across plugins. Four servers are included for it: HubSpot, Salesforce, Close and Monday. Salesforce needs setup at the organization level. The plugin's CONNECTORS.md also lists four other options for the category, namely Pipedrive, Attio, Zoho CRM and Copper.